A consulting firm's developer looks after an MCP tunnel in Claude Enterprise that serves a project-tracking server. To adopt a new certificate setup quickly, he considers copying a few files from the running install and skipping most of the installation steps, since the tunnel already exists.

A certificate option change calls for the full setup. The second install, which replaces the running one, is created by following the Helm setup or the Docker Compose setup from start to end, as another install of an existing tunnel. He selects the new certificate option during that setup. On Helm he also uses the `gateway.replicaCount` chosen to keep all installs at three tunnel clients (pods and hosts) or fewer, which is `1` beside one default install. The new install gets another install name and a new directory.